Terminal users who run Claude Code without feature-flag fetching, that is on Bedrock, Vertex or Foundry, behind an LLM gateway, or with `DISABLE_TELEMETRY`, got working MCP tasks in release 2.1.319. These are tool calls that an MCP server runs as tasks. Anyone who does not want them can switch the feature off with an environment variable, setting `CLAUDE_CODE_DISABLE_MCP_TASKS` to `1`:

```
CLAUDE_CODE_DISABLE_MCP_TASKS=1
```